Anthropic's single-agent-loop skill (repository anthropics/single-agent-loop-kit) moves a multi-agent system toward one agent loop, and it scores every change on the same eval before and after. A subagent is removed only when the numbers say that its replacement holds. The skill states its aim directly: "Keeping a subagent is a fine outcome. The goal is a system you have evidence for, not the smallest possible number of agents."